After a fresh deployment, an engineer at a ferry operator needs a quick script proving that Claude can call a tool on a test service inside the company network, ahead of hooking up timetables.

The test service is a Model Context Protocol (MCP) server behind an MCP tunnel on Claude Platform (research preview). The Python SDK reaches it through the beta Messages API, here with `claude-opus-5-6`:

```python
import anthropic

client = anthropic.Anthropic()

response = client.beta.messages.create(
    model="claude-opus-5-6",
    max_tokens=1000,
    messages=[{"role": "user", "content": "Use the hello tool to greet tunnel."}],
    mcp_servers=[
        {
            "type": "url",
            "url": "https://echo.YOUR_TUNNEL_DOMAIN_HERE/mcp",
            "name": "echo",
        }
    ],
    tools=[{"type": "mcp_toolset", "mcp_server_name": "echo"}],
    betas=["mcp-client-2025-11-20"],
)

print(response)
```

The `mcp_servers` entry gives the server's URL and a `name`. The `mcp_toolset` tool refers to that server through `mcp_server_name`, so both read `echo`. The engineer substitutes the real tunnel domain and runs the request in the workspace where the tunnel was created.